**First time writing a Skill for Claude Code. After I've written my instructions, is there a register step?**

There isn't one. A custom Agent Skill in Claude Code is a directory with a `SKILL.md` file inside it, placed in `~/.claude/skills/` (personal) or `.claude/skills/` (project). Claude discovers the Skill and uses it automatically when it is relevant.

For example, `.claude/skills/release-notes/SKILL.md` could begin like this:

```markdown
---
name: release-notes
description: Drafts release notes from a list of changes. Use when the user asks for release notes or a changelog.
---

# Release Notes

## Instructions
Group the changes into features and fixes.
```

The YAML frontmatter requires `name` and `description`, and the description must say both what the Skill does and when Claude should use it.